**Q: My developers leave Claude Code open all day. If the policy our helper script produces changes at noon, do they all have to restart to pick it up?**

Not if you set `policyHelper.refreshIntervalMs` in your managed settings. The policy helper is the executable that computes managed settings, and this key has Claude Code run it again in the background on an interval, so policy changes reach sessions that are already running.

Each refresh ends one of two ways. If it succeeds, the new output replaces the earlier managed settings with no restart. If it fails, Claude Code keeps the policy it already has, and `/status` shows the failing refresh and its reason until a later refresh succeeds.